**`google-chrome` and `CHROME_PATH` in Claude Code cloud sessions**

`google-chrome` and `CHROME_PATH` are the usual Chrome names that Claude Code 2.1.318 (November 4, 2026) added to cloud sessions. Cloud sessions have a built-in Chromium browser, and these two names lead to it. The addition was made so that tools other than Playwright can find that browser.